Finding a tool that works with Claude and trying it with a single click was the purpose of a directory that Anthropic announced on July 14, 2025. The announcement, filed under the Claude apps product, described it as a new directory of tools that connect to Claude, open for users to explore. This is the Claude connectors directory, where a connector is a link between Claude and an app or service.